Once Claude has finished a company newsletter, the route to readers depends on how they will read it. For a printed copy, the digest is converted to PDF. For a shorter update in Slack, the user asks Claude to post a condensed version there. For the interactive HTML publication itself, the user sends the link to the artifact, keeping in mind that invitees must have Claude accounts.